**Worked example: tracing one quote request through a Claude chatbot's message list**

Eva is a car insurance assistant built with Streamlit and the Anthropic Python SDK, configured with the model `claude-opus-5-6`. Her `ChatBot` class appends every turn to `st.session_state.messages`. Tool use means that Claude names a tool and its arguments, and the application runs it.

*Entries 0 and 1* are created only when no history exists yet. The task prompt occupies the opening user turn, and a short assistant reply acknowledges it:

```python
if "messages" not in st.session_state:
    st.session_state.messages = [
        {"role": "user", "content": TASK_SPECIFIC_INSTRUCTIONS},
        {"role": "assistant", "content": "Understood"},
    ]
chatbot = ChatBot(st.session_state)
```

*Entry 2* arrives when a customer asks for a premium. The app echoes the text and shows a spinner until the placeholder is filled:

```python
if user_msg := st.chat_input("Type your message here..."):
    st.chat_message("user").markdown(user_msg)
    with st.chat_message("assistant"):
        with st.spinner("Eva is thinking..."):
            response_placeholder = st.empty()
            full_response = chatbot.process_user_input(user_msg)
            response_placeholder.markdown(full_response)
```

Suppose `claude-opus-5-6` asks for the quote tool `get_quote`. *Entry 3* then stores the assistant's content blocks, *entry 4* stores a list holding a `tool_result` block, and *entry 5* stores the final reply text.

The history loop decides what the customer sees:

```python
for message in st.session_state.messages[2:]:
    if isinstance(message["content"], str):
        with st.chat_message(message["role"]):
            st.markdown(message["content"])
```

Entries 0 and 1 fall outside the slice. Entries 3 and 4 are not strings and fail the check. Only entries 2 and 5 are drawn.

Other tools follow the same path. A customer service agent can look up customer information, retrieve order details or cancel an order on the customer's behalf, which brings live data into Claude's replies and makes the service more personalized and efficient.